`POST /v1/organizations/users/{user_id}`, which updates a member's role, and `POST /v1/organizations/invites`, which creates an invite, share a restriction in Claude Enterprise organizations: the Admin API assigns only `user` or `managed` through them. Picking `managed` raises the scope requirement, so the key must hold `write:rbac_groups` in addition to `write:members`. The extra scope applies because a managed member draws permissions from the custom roles attached to their groups.